**Q: If I create my Foundry resource and pick any Claude model, is there a deployment setting that keeps inference in the United States?**

There is such a setting, but it doesn't work with any model. In the Microsoft Foundry deployment settings, **Region scope** has two values, **Global** and **Data Zone**. Selecting **Data Zone** creates a US Data Zone Standard deployment, and that deployment type keeps inference within the United States.

The condition is hosting. **Data Zone** applies only when the deployment is hosted on Azure, so choose a Claude model that has Azure hosting and select its Azure-labeled entry under **Model version**. A deployment hosted on Anthropic uses the Global Standard type. Claude Opus 5.6 is hosted on Anthropic only, which rules it out for a US Data Zone deployment.